**Echo an agent's text, then exit once it waits (Python)**

A small debugging script for Claude Managed Agents (beta) often needs two behaviors: write out the text that one agent produces, and quit once that agent is waiting for input. Text arrives in `agent.message` events as content blocks, so the script checks `block.type` before printing. The wait shows up as `session.thread_status_idle`. Both come from the stream that the Python SDK opens with `client.beta.sessions.threads.events.stream`:

```python
with client.beta.sessions.threads.events.stream(thread.id, session_id=session.id) as stream:
    for event in stream:
        match event.type:
            case "agent.message":
                for block in event.content:
                    if block.type == "text":
                        print(block.text, end="")
            case "session.thread_status_idle":
                break
```